Permanent deletion is possible outside `slab/` in an Amazon S3 bucket used as customer-owned storage for the Enterprise Frontier Safeguards (EFS) beta. Transcripts, Safety Cases, summaries and Safety Notices can be removed for good by the transcripts and review roles, although the team's responses are outside those roles' reach. Versions under `media/` can be removed for good by the media-erasure role. Only `slab/` is covered by a policy statement that blocks version deletes, and that statement is `NobodyHardDeletesSlabVersions`.